Each security warning shows up once in a session and is not repeated within it, even when Claude attempts to write the same potentially unsafe pattern a second time. The term for this in the plugin's Claude marketplace listing is "session-scoped". It describes how the Security Guidance plugin delivers the warnings that it raises before Claude's file edits proceed.